A design team may want to find components that are named inconsistently or that carry hardcoded values. It may need written documentation of one component's variants, states and accessibility notes, or a new pattern that matches what already exists. Anthropic covers those three jobs, summed up as auditing, documenting and extending a design system, with a skill called design-system. It ships inside the Design plugin in the knowledge-work-plugins GitHub repository.